**Our internal MCP server just wants a bearer token. Setting up a vault feels like overkill, so is there a shortcut in Claude Managed Agents?**

There is no shortcut. A credential of type `mcp_oauth` or `static_bearer` in a vault, the credential store that Anthropic manages, is the only way to authenticate to an MCP (Model Context Protocol) server. The agent's `mcp_servers` array has no auth field.

Store the token with `mcp_server_url` set to your server's URL, then attach the vault when you create the session:

```json
{
  "agent": "agent_abc123",
  "environment_id": "env_abc123",
  "vault_ids": ["vlt_abc123"]
}
```

When the agent connects to the server at that URL, the token is injected automatically. Don't paste the token into the system prompt or a user message as a workaround, because it would persist in the session's event history.